Priyanka, a second-year analyst at a small advisory firm, has been asked to prepare a first draft of a confidential deal document about a packaging company called Harlow Mills. She has the Investment Banking plugin from Anthropic's GitHub repository anthropics/financial-services installed and wants to know which shortcut produces that document.

The one she needs is `/cim`, which drafts a Confidential Information Memorandum, abbreviated CIM. Its argument is a company name, following the pattern `/cim [company name]`. Priyanka therefore types:

```
/cim Harlow Mills
```

Other commands in the plugin produce different deal materials. `/teaser` writes an anonymous one-page company teaser, and `/process-letter` covers bid instructions and process correspondence. For the memorandum itself, `/cim` with the company's name after it is the correct choice.